# Self-check quiz: tokens, toolsets and dropped images

Answer each question before reading on. All five concern the MCP connector, the beta feature that links a Messages API request to remote Model Context Protocol (MCP) servers.

**1. You need an OAuth access token to test a server. What can you run, and what does it require?**
Run the MCP inspector with `npx @modelcontextprotocol/inspector` on a machine that has Node.js. The `access_token` it yields is pasted into `authorization_token` in the server's configuration.

**2. Put these inspector controls in order: Quick OAuth Flow, Continue, Transport type, Open Auth Settings.**
**Transport type** comes first, set to **SSE** or **Streamable HTTP** in the left sidebar, followed by the server URL. **Open Auth Settings**, found after **Need to configure authentication?**, is next. Then click **Quick OAuth Flow** and authorize. Last, click **Continue** through **OAuth Flow Progress** until **Authentication complete** appears.

**3. A request has two servers. Whose tools does this entry in `tools` defer?**

```json
{
  "type": "mcp_toolset",
  "mcp_server_name": "mcp-server-2",
  "default_config": { "defer_loading": true }
}
```

Only those of `mcp-server-2`. The other server has a separate toolset, along with its own `url`, `name` and `authorization_token`.

**4. `claude-opus-5-6` faces dozens of tools across several servers. Name two ways to help it choose.**
Make tool descriptions clear and specific, since selection rests on names and descriptions. Also consider `defer_loading` with the Tool search tool, which surfaces only relevant tools for each query.

**5. With `mcp-client-2026-11-21` set, one tool reports an error alongside a PNG, and another returns an animated GIF. Which image is certain to be left out?**
The PNG, because images are always omitted when the tool reports an error. The animated GIF can be omitted, as can images that are very small, too large, too many, or outside JPEG, PNG, GIF and WebP.